**Shipping tools that start when a plugin is enabled**

To give Claude Code users Model Context Protocol (MCP) tools that come up automatically, an author can bundle the server in a plugin. Once someone enables that plugin, Claude Code launches its servers and offers the tools alongside any MCP tools the person configured by hand. The definition goes under `mcpServers`, either inline in `plugin.json` or in a `.mcp.json` file at the plugin root. Servers delivered this way are called plugin-provided MCP servers. A `.mcp.json` example:

```json
{
  "mcpServers": {
    "database-tools": {
      "command": "${CLAUDE_PLUGIN_ROOT}/servers/db-server"
    }
  }
}
```